**Q: My C# app subscribes to the Zoom wrapper's status event, and I just want to show the text in a label. I assume I can set the label straight from the handler?**

No. The Zoom plugin's SDK wrappers guide says a handler for the `SessionStatusChanged` event of the `ZoomSDKManager` wrapper must make its control updates on the UI thread. The call that gets you there depends on the framework. WPF wraps the update in `Dispatcher.Invoke` with a lambda, while WinForms uses `this.Invoke` with a `MethodInvoker` delegate. Both go inside `OnSessionStatusChanged(string status, string message)`.

WPF:

```csharp
Dispatcher.Invoke(() => {
    StatusLabel.Content = $"{status}: {message}";
});
```

WinForms:

```csharp
this.Invoke((MethodInvoker)delegate {
    statusLabel.Text = $"{status}: {message}";
});
```